The Entity Management module of the cold-start-interview skill in Anthropic's corporate-legal plugin has a fallback for users who upload no org chart or entity list: Claude asks questions and builds a starter entity table from the answers. It asks roughly how many active entities there are, the key jurisdictions, the registered agent, whether an entity management system or a spreadsheet is used, and the cap table tool. It also asks who owns routine filings (annual reports, foreign qualifications, registered agent renewals), whether subsidiaries have their own governance cadence, and whether intercompany agreements such as services agreements, IP licenses or loans exist.